Over 20 tools for managing Supabase infrastructure come in one Claude Code plugin, and they are used by talking to Claude in natural conversation. The tools work through a direct connection between Claude and the user's own Supabase backend. This toolset belongs to the official Supabase plugin, listed in the Claude plugin marketplace.